**No new key for browser-started Cowork transcripts**

A Claude Enterprise organization that already held a Compliance Access Key with the `read:compliance_user_data` scope needed no other credential to read Cowork sessions begun on claude.ai web or mobile. One session's transcript comes from:

```
GET /v1/compliance/apps/sessions/remote/{session_id}/messages
```

The list of sessions comes from:

```
GET /v1/compliance/apps/sessions/remote
```

These are the Compliance API's remote session endpoints, launched in beta on August 3, 2026; beta status ended for Cowork sessions on August 26, 2026.